Both `.asResponse()` and `.withResponse()` hang off the `APIPromise`, the promise returned by most Anthropic TypeScript SDK methods, but they fit different jobs. `.asResponse()` hands over the raw `fetch()` `Response` once a successful response's headers arrive and leaves the body unread, which suits custom parsing or streaming logic. `.withResponse()` fits code that wants the parsed data and the raw `Response` together. Either method throws an `APIError` for an error status.

```typescript
const response = await client.messages
  .create({
    max_tokens: 1024,
    messages: [{ role: "user", content: "Hello, Claude" }],
    model: "claude-opus-5-6"
  })
  .asResponse();
console.log(response.statusText);
```